**Did Ramp just pick Claude Code by default, or did they look at other AI coding assistants first?**

They compared options first. According to Anthropic's customer story on Ramp, the financial operations platform, Ramp's engineering team evaluated multiple AI coding assistants and found that Claude Code offered unique capabilities matching its development needs. Two qualities mattered most to the team: Claude Code's effective tool integration and its strong code suggestions. In the team's view, those set it apart from other AI models. Tool integration shows up in how Ramp went on to use it, with connections from Claude Code to testing frameworks, project management systems and observability tools such as Datadog and Sentry.